A solo developer testing a Windows app for online chess coaching finds that the call meant to show a newly arrived opponent's video comes back with error code 2. The code runs as soon as the opponent enters the session:

```cpp
void onUserJoin(IZoomVideoSDKUserHelper* helper,
                IVideoSDKVector<IZoomVideoSDKUser*>* userList) override {
    for (int i = 0; i < userList->GetCount(); i++) {
        IZoomVideoSDKUser* user = userList->GetItem(i);
        user->GetVideoCanvas()->subscribeWithView(hwnd, aspect, resolution);
    }
}
```

According to the Zoom plugin's Windows video-rendering example, in Anthropic's knowledge-work-plugins repository, this exact pattern is wrong. Calling `subscribeWithView(hwnd, aspect, resolution)` on a user's canvas inside `onUserJoin` returns Error 2 (`Internal_Error`) because the video is not ready. The Zoom Video SDK's Canvas API renders video directly to a window, and the example waits before asking it to do so. It subscribes in `onUserVideoStatusChanged` instead, and only after `user->GetVideoPipe()->getVideoStatus()` returns a status whose `isOn` field is true.